Some teams want their own code to decide what goes into each request to Claude and what happens after each reply. Anthropic offers two ways to build with Claude, and a pre-built harness such as Claude Managed Agents is aimed at a different need, namely long-running and asynchronous work. Custom agent loops and fine-grained control call for prompting the model directly, which is what the Messages API provides.